**Q: New to the Claude API here. When I delete a telemetry destination, how do I tell it which one?**

You identify it by ID in the URL. The beta Delete a Telemetry Destination endpoint has a single path parameter, `destination_id`. It is a string holding the destination's ID, and these IDs have the form `tdst_...`. The value fills the last segment of the path:

```
DELETE /v1/organizations/telemetry_destinations/{destination_id}
```

In a shell script you might keep the ID in a variable and build the URL as `https://api.anthropic.com/v1/organizations/telemetry_destinations/$DESTINATION_ID`. Double-check the value first: the destination it names is deleted along with its workspace list and can't be restored.